Fatima builds firmware tools, and Claude Code is midway through a job in the terminal on her workstation. She wants to step out for lunch and answer its questions from her phone. She assumes she has to restart the job in the cloud.

The feature she needs is Remote Control. Claude Code sessions in a terminal, in an IDE, or in the Desktop app with **Local** selected run on the user's own machine. Remote Control lets her reach such a local session from a phone or a browser, and the session goes on running on her workstation.

A cloud session is a different thing: a Claude Code session that runs on cloud infrastructure. It suits work she wants running away from her machine, but it isn't the way to steer the session already open in her terminal.